A tutor who runs lessons on Zoom wants to pull up a list of his drawing boards and open a particular one, and he would like to start with a sign-in method that has already been shown to work. The Zoom plugin for Claude, a partner-built plugin in the anthropics/knowledge-work-plugins repository, records one in its Whiteboard MCP reference. User OAuth with Whiteboard scopes (the permissions an access token carries) was the verified working path for two Zoom Whiteboard MCP tools, `list_whiteboards` and `get_a_whiteboard`.

The plugin's README has the user export that bearer token before using the bundled Whiteboard MCP server:

```bash
export ZOOM_WHITEBOARD_MCP_ACCESS_TOKEN="your_zoom_user_oauth_access_token"
```

The required scope set includes `whiteboard:read:list_whiteboards` and `whiteboard:read:whiteboard`, so the tutor's token needs both.